`profile_info_required` is the error that the QuickBooks connector returns when profit and loss (P&L) data is requested before the QuickBooks business profile is set up, according to the content-strategy skill in Anthropic's Small Business plugin. The skill says new QuickBooks users often skip this setup, which covers industry and business name. Its example of the failure looks like this:

```
User: "What should I post?"
Skill: [calls profit_loss_quickbooks_account] → Error: "Profile required"
```

The user is left confused and doesn't know what to do next.